**Q: After I edit a Claude Tag credential, do people have to start new Slack threads for the change to take effect?**

No. Agent Proxy, the component that injects Claude Tag's credentials at the network boundary, begins applying an edit within about a minute after you save it. That holds for edits to a credential and for edits to a domain entry alike. The change reaches threads that are already running as well as new ones, so a conversation Claude is in the middle of picks up the new restriction too. If you've just tightened a credential, for example to block `DELETE`, allow roughly a minute after saving before you expect requests to follow the new rule.